The term *orchestration mode* names a session-level switch that a developer builds on the Claude API, shown in Anthropic's Python example with `claude-opus-5-6`. Switched on, it has the model put maximum thoroughness behind every substantive request: the model scouts the task itself first, then by default fans the work out to parallel subagents (separate model conversations that each handle one subtask). Switched off, the orchestration tool remains the same tool but returns to per-request opt-in. The setting covers a whole session, not an individual call.